The JWT-SVID audience for Anthropic's Workload Identity Federation is a fixed string, `https://api.anthropic.com`. A JWT-SVID is a SPIFFE workload's identity as a signed JSON Web Token, and the audience is requested when the token is fetched. Set this string as `jwt_audience` in spiffe-helper, pass it in the Workload API `FetchJWTSVID` call, and enter it in the `audience` matcher of the Anthropic federation rule.